A freelance translator keeps her client documents in folders on her laptop. Each time she wants help with one, she copies the text into a chat with Claude and then pastes the result back into a new file by hand. She wonders whether Claude could open the documents where they sit and save its work beside them.

The Filesystem extension is made for this. It is listed in the Claude plugin marketplace at claude.com/marketplace/plugins/filesystem, with the summary "Let Claude access your filesystem to read and write files." The extension allows Claude to interact with the local filesystem, meaning the files and folders on her own computer, and to read and write files directly. Because Claude can do both, it can read a document in place and write the result to a file. To get it, she opens the listing and selects "Add to Claude."